Is the job waiting in line, or actually working? A developer on a ski-resort trip planner has started a rebuild of the agent's long-term notes and has been guessing from the clock.

Dreams in Claude Managed Agents, a research preview on the Claude API, answer this through the `status` field. A dream is an asynchronous job that turns a memory store and past sessions into a new, reorganized store. The value `pending` means it was created successfully and is queued. The value `running` means the pipeline is processing, and in that state `usage` updates as work progresses, so the token counts serve as a sign of activity.

With the Python SDK, which sets the required `dreaming-2026-04-21` beta header for you:

```python
dream = client.beta.dreams.retrieve(dream.id)
print(f"status={dream.status} input_tokens={dream.usage.input_tokens}")
```

In C# and Go the fields are `Status` and `Usage`.